On call for a recruiting platform, Diego sees Zoom rejecting requests with HTTP 429. He has to tell his team whether the wait is a moment or until the day's allowance resets.

Two headers settle it, according to the rate limiting guide in the Zoom plugin from Anthropic's knowledge-work-plugins repository. `X-RateLimit-Reset` is a Unix timestamp for when the per-second limit resets. `Retry-After` is an ISO 8601 datetime for when the daily limit resets. The guide's per-second 429 example includes these lines:

```
X-RateLimit-Type: QPS
X-RateLimit-Reset: 1705312800
```

Its daily 429 example includes these:

```
X-RateLimit-Type: Daily-limit
Retry-After: 2025-01-20T00:00:00Z
```

Type `QPS` with `X-RateLimit-Reset` means a per-second limit, and type `Daily-limit` with `Retry-After` means a daily one. The two values use different formats, so Diego's code must parse one as a Unix timestamp and the other as a datetime.